Someone who wants to create a frontend interface, a presentation or a marketing graphic, or to redesign one that already exists, can find a plugin for that purpose in the Claude marketplace. The plugin does this design work on an infinite canvas that carries its own name. It is called Superdesign, and its marketplace page offers an "Add to Claude" link.